Claude Opus 5.5 holds both the science and the financials of a company in context at once, which lets it reason through multi-step problems where a change in one domain cascades into another. A follow-up prompt in a biotech due-diligence session can use this directly: "Model what happens if Phase III misses the superiority endpoint by a narrow margin." The prompt can go on to ask whether management pivots to non-inferiority and how that choice affects timeline, cash runway and valuation.